**Blocking only certain paths on a host**

*Our artifact server has one route I'd rather Claude Tag didn't call. Can a domain block target a path, or is it all or nothing?*

It can target paths. A new block starts out covering all HTTP methods and all paths on the host. To narrow it, open **Advanced** in the block form and enter regular expressions under **Path patterns (optional)**, for example:

```
^/api/npm/
```

With a pattern in place, the block covers only the paths that match. There is a tradeoff: blocking the whole host is more dependable than matching paths. Whenever Claude can do without the host entirely, leave **Path patterns (optional)** empty.